**Image platforms in Claude Enterprise MCP tunnel release 3.0.0**

`tunnel-client` (the tunnel client image, `v0.4.9`) and `tunnel-gateway` (the proxy image, `v1.0.0`) were each available for two platforms in release 3.0.0 of the Claude Enterprise MCP tunnel stack. The first was `linux/amd64` and the second was `linux/arm64`. The release was dated December 15, 2026, and it named no other platform for these images.